**Q: I published the TXT record for Claude for Government and clicked Verify now, but it failed. Also, once it passes I can delete the record, right?**

A first failure can simply be a matter of timing. DNS changes take time to propagate, so wait a short while and click **Verify now** again on the Identity and access page. The button is meant to be used once the record is live on the domain you claimed.

Don't delete the record afterward. The DNS TXT record shown when you claim a domain should stay published after verification succeeds, for as long as your agency is using Claude for Government.